Nobody who built a craft brewery's tasting-note generator still works there, yet it keeps calling the Claude API every week. The new developer is relieved that it runs and uneasy that its secret belongs to no one on staff.

She has inherited a legacy workspace key. This type of Developer API key acts as no one, and staff departures don't stop it: it goes on working after the people who set it up have gone. That is the reason to move off it, and a replacement brings better security and better observability. Personal keys and service account keys are tied to an identity, so they don't outlive their owners.

The right replacement follows from where the generator runs: Workload Identity Federation for a workload with an identity provider, CLI sign-in for code on her own computer, and a personal or service account key for other code.